The solo developer behind a florist's ordering assistant has three functions for Claude to call: check bouquet availability, quote a delivery fee and reserve a time slot. Her draft glue code, which runs each function and packages the answer, is already longer than the functions themselves.

Claude Platform offers the SDK tool runner for this job. When Claude wants a tool, the Messages API response ends with the stop reason `tool_use`, and something has to run the tool and return the result. The tool runner executes the tools automatically and manages that `tool_use` loop, the formatting of results and retries. For most tool use cases it takes much less code than manual handling.

One exception applies: the tool runner does not support async tools, whose calls can still be running after a response ends. If the florist adds one, it needs a loop built for async tools.